**I've built agents with custom tools before, and I wrote the execute-and-reply loop myself. Is web search on the Claude API the same amount of work?**

It's less. Web search is a server tool, and the Claude API executes server tool calls itself, in an agentic loop on the server side. The call and its result both show up in the response, and your code performs no search.

One responsibility stays with you. On a long-running turn, the API might pause that loop and return `stop_reason: "pause_turn"`. Your application should check for that value and, when it appears, pass the paused response back as-is in a new request with the same tools. Code that treats every response as a finished answer will mistake a paused turn for a complete one.